**Q: I'm new to Zoom's prebuilt video UI. Do I have to take the whole interface as one block, or can I place pieces of it myself?**

You can do either. The ui-toolkit skill in the partner-built Zoom plugin, kept in Anthropic's knowledge-work-plugins repository, describes two ways to use the Zoom Video SDK UI Toolkit. Composite mode renders the full UI in one container. Components mode uses individual UI pieces, such as the chat panel or the participants list, each shown through its own method. The skill's beginner learning path starts with Composite and leaves Component Mode for the intermediate stage.

```javascript
// Start a session in a container
uitoolkit.joinSession(container, config);

// Show an individual piece
uitoolkit.showChatComponent(container);
```

The skill also warns never to call components before `joinSession`.